# Troubleshooting: the Claude response has no final answer after a tool-enabled request

**Symptom.** A Python application calls the Messages API with tools on Claude Sonnet 5.5 (`claude-sonnet-5-5`) and prints the reply, but the text only announces what Claude is about to check.

**Check the response object first.** Four attributes in the Anthropic Python SDK show where the exchange stands:

```python
print(f"Response ID: {response.id}")
print(f"Stop reason: {response.stop_reason}")
print(f"Model: {response.model}")
print(f"Content blocks: {len(response.content)} blocks")
```

`response.id` identifies the message and begins with `msg_`. It differs from the ID on an individual tool request inside `response.content`, which begins with `toolu_`.

**Read the stop reason.** A value of `tool_use` means that Claude has paused to request a tool call, and any text in that turn is not yet the final answer. In the Claude Cookbook weather example, the first reply stopped with `tool_use`, and the reply containing the actual recommendation stopped with `end_turn`.

**Fix.** Handle the exchange as a loop rather than a single call. The Cookbook notebook "Extended thinking with tool use" starts its history with the original user message and keeps going while Claude asks for tools:

```python
full_conversation = [user_message]
while response.stop_reason == "tool_use":
    # append the assistant turn unchanged, run the tools,
    # append their results, then send the follow-up request
    ...
```

Each pass must reassign `response` to the follow-up reply so that the condition tests the newest stop reason. A `while` loop also covers the case where Claude Sonnet 5.5 reads one result and then requests another tool, which a single `if` check would leave unanswered.